**Q: We already restrict SSH hosts for Claude Desktop from the admin console. Is there any point in also pushing the list to laptops?**

Yes. Put the same `sshHostAllowlist`, the key that limits which hosts Code tab SSH sessions can reach, in server-managed settings and on each computer. Claude Desktop v3.1623.0 or later reads both, and normally a host must match each list you set. Users aren't held to both lists in cases such as these:

- After each launch, until Desktop has fetched server-managed settings.
- When a user signs in to another organization or a personal account.
- When `managedSourcesBehavior` is `"merge"` in your highest-ranked managed source, where a host that only one list contains can be allowed.

Identical lists in both places cover all three cases.